# True or false: five claims about the Anthropic TypeScript SDK

**"A `ToolError` can carry any content block."** False. A tool's `run` function, the code that executes when Claude calls the tool through the beta `toolRunner()` method, signals a problem to the model with a throw:

```typescript
import { ToolError } from "@anthropic-ai/sdk/resources/beta/messages";

throw new ToolError(`Invalid URL: ${input.url}`);
```

Only a string or text blocks may be passed. An error result with anything else is rejected by the Claude API.

**"The message of an ordinary `Error` thrown in `run` is lost."** False. The SDK turns that message into a text content block.

**"The `mcp_servers` parameter covers every Model Context Protocol (MCP) need."** False. That Claude API parameter lets Claude connect directly to remote MCP servers, and it fits when they are accessible by URL and only tools are required. Local servers, prompts, resources, or more control over the connection are reasons to use the SDK's beta MCP helpers.

**"The MCP helpers differ in which MIME types they accept."** True. `mcpResourceToFile()` works with any MIME type. `mcpResourceToContent()` and `mcpMessages()` throw `UnsupportedMCPValueError` on a value that the Claude API doesn't support, such as an unsupported MIME type or a resource link.

**"Once a Message Batch has ended, the code can read each message without a check."** False. A Message Batch is a group of Messages API requests, and `.processing_status === 'ended'` means that its results are available. Each entry still needs a test:

```typescript
const results = await client.messages.batches.results(batch.id);
for await (const entry of results) {
  if (entry.result.type === "succeeded") {
    console.log(entry.result.message.content);
  }
}
```